**When `anthropic-version` is mandatory for listing Plugin versions**

A request for a Plugin's versions can go out with no beta header, provided it carries the `anthropic-version` header, for example `anthropic-version: 2026-10-21`. Dropping both headers is not allowed. The optional beta header in question is `anthropic-beta: ce-plugins-2026-09-01`, and the endpoint is List Plugin Versions, `GET /v1/organizations/plugins/{plugin_id}/versions`, in the Plugins API that Anthropic offers to Claude Enterprise organizations only.